**Running the Claude Cookbook RAG end-to-end eval. Any progress output? How slow is it?**

The evaluation in the Claude Cookbook guide "Retrieval augmented generation" (July 2, 2024) prints running accuracy along the way. One recorded run, with Claude 3 Haiku generating answers and Claude 3.5 Sonnet judging them, showed this at the halfway point:

```
Processed 50/100 questions. Current Accuracy: 0.6800
```

That is 0.68 accuracy after 50 of the 100 questions, at roughly 4 to 5 seconds per question. Expect different absolute values when you re-run it on current models. A full run may also hit rate limits, depending on your usage tier, and the guide suggests skipping the full end-to-end evaluation if you want to conserve tokens.